A product manager for a warehouse-inventory assistant on the Claude API needs to choose between two prompts this week. The review of her test suite arrives with forty bullet points, and the one about a train/test split chosen by score is number thirty-one.

An eval audit report should cover the handful of issues that matter for the decision the user is making. Listing every deviation from an ideal eval buries the important ones, as happened here. The report should be neither exhaustive nor preachy.

The reviewer's fix is to start from the decision, which is prompt A or prompt B, and keep only the findings that bear on it. The split problem is likely to make the numbers actively misleading, so it goes first. A few other relevant items follow, and the deviations with no bearing on her choice are dropped.